**There's a button at the bottom of my html-plan page that says "3 to answer". What does it do?**

It takes you to the next decision that you have not yet opened. The html-plan community plugin writes a plan as one HTML page, and each decision in that plan has a number. The button at the bottom of the page, with a label like "3 to answer", is the way to move through those numbered decisions.

Because the plan is a tree that you open one level at a time, the button saves you from searching the tree for what is left. Once you have made your choices, you press **Respond** and paste the answer back to Claude.